# The files of the daily-brief quickstart

The daily-brief quickstart in the `anthropics/claude-quickstarts` repository is a Claude Managed Agents project: a scheduled agent that reads Slack channels and GitHub pull requests and posts one short brief each weekday morning. Its resources are defined as files under `agents/daily-brief/`.

Two of them are Markdown files. `agent.md` declares the model and tools in frontmatter, and its body is the list of run steps. `deployment.md` holds the schedule, time zone, budget, vault and memory stores, and its body is the first message.

The remaining resource files are YAML. `environment.yaml` is the network allowlist for the sandbox. The `memory_store_*.yaml` files define two stores: the user's preferences, which the agent can only read, and the agent's own state. `vault.yaml` defines just the container for the Slack and GitHub credentials. The script `agents/setup.sh` applies all of these files, adds the credentials and attaches the vault. `ant apply` records the resulting resource IDs in `claude-lock.json`, which this quickstart git-ignores.

Four helper scripts cover daily use:

```
scripts/run.sh                start a run now and show what happened
scripts/seed-preferences.sh   write preferences.md into the preferences store
scripts/reset-state.sh        empty the state store after test runs
scripts/teardown.sh           remove everything setup.sh created
```

`scripts/run.sh` also prints what each run cost, and the teardown script removes all six resources.

Outside the `agents` folder, `slack/manifest.yaml` defines the Slack app with two scopes, `channels:history` and `chat:write`. Private channels need a third scope, `groups:history`, and the README says to read its security notes before adding it.